Python, TypeScript and Go developers who run Claude Managed Agents sandboxes on their own infrastructure already have a component in their SDK that takes sessions from a self-hosted environment and executes the tool calls. Someone who prefers the command line finds such a component in the `ant` CLI. These components are the prebuilt self-hosted workers, and the CLI plus those three SDKs are where they ship.